**`anthropic/maxResultSizeChars` in Claude Code**

`_meta["anthropic/maxResultSizeChars"]` is an annotation that the author of a Model Context Protocol (MCP) server places on one tool's entry in the `tools/list` response. It tells Claude Code how long that tool's results may be before they are persisted to disk. The default threshold is 50,000 characters. When a tool carries the annotation, Claude Code moves that tool's threshold up to the declared number, but never beyond a hard ceiling of 500,000 characters. The annotation is set per tool, so each tool that needs the larger allowance declares it in its own entry.